**Replacing a `tool_result` block in the last message works in my stateless loop. Does the same trick work on a message thread?**

Not directly. On a Claude API message thread, a later request can't alter a message that was sent earlier. That matters for async tools, because some situations call for replacing a result. One example is swapping a call's first running result for its final result after you leave out an empty response from Claude. Another is merging a progress update with newer output.

To make such a change, edit your application's own copy of the conversation so that the block holds the right result, then replay the conversation in a new thread.